# The reach of an allow permission across marketplace plugins

An administrator who sets `"allow"` for a server named `crm` in Claude Desktop on 3P, with one plugin in mind, also allows any `crm` server in the other plugins from the organization's marketplaces, even one at a different address. The permission follows the MCP server's name only. To restrict which addresses plugin servers may use, the administrator configures `allowedPluginMcpServers`.